**Q: The "60 hours saved" figure for the Nakama agent fleet is the rep's own estimate rather than an independent measurement, isn't it?**

It is his own estimate. Shahboz Ibragimov, a business development representative on Anthropic's Japan team, gave it in his October 16, 2026 post about the Nakama, his fleet on Claude Managed Agents (beta). He looked at the weekly log of what the agents got through and counted each task as the time it would have taken him to do manually, which came to around 60 hours of work. He said he spent the freed time on work that agents can't yet do effectively: conversations with customers, outbound strategy, cross-functional projects and helping teammates build their own fleets.